**Troubleshooting: broken tool input after enabling `eager_input_streaming` on the Claude API**

These entries cover streamed requests where a user-defined tool sets `eager_input_streaming: true`, which sends input fragments without server-side buffering.

**Symptom: the tool received a shortened argument and nothing threw.**
The Python and TypeScript SDKs build the input with a forgiving partial-JSON parser. A quote left unescaped inside a string closes that string early, and junk after the end is discarded, so malformed input often yields an object rather than an exception. Validate the parsed input against the tool's schema before executing anything.

**Symptom: a `tool_use` block is present, but `stop_reason` is not `tool_use`.**
The block may be incomplete, so run no tools. The next move depends on the value:

| `stop_reason` | Action |
| --- | --- |
| `max_tokens` | Retry with a higher `max_tokens` |
| `model_context_window_exceeded` | Shorten the conversation |
| `refusal` | Stop |
| `schema_enforcement_failed` | Stop |
| `pause_turn` | Continue the turn without running tools |

**Symptom: `ValueError` while reading a Python stream.**
Some JSON cannot be parsed even by the tolerant parser, and the Python SDK then raises `ValueError` from the stream iterator. Place the entire `with client.messages.stream(...)` block inside the `try`. The SDK tool runners (beta) surface the same parse error as they iterate, so with a runner the `try` goes around its loop.

**Symptom: there is no ID for an error `tool_result`.**
This follows from when the exception fired. In a Python stream, or in either the Python or the TypeScript tool runner, the SDK raised before the `tool_use` block was complete, leaving no `tool_use_id` to answer. Send the request again instead.